Setting a request timeout, validating responses through an option, modifying client options, and clearing thinking as part of context management all became possible in the Anthropic C# SDK on 2025-11-05. These additions came with one breaking change: the SDK's model objects became immutable, which can affect code that changed them after creation. The release was version 0.2.0.